**I added a Claude Code mod that answers some tool calls itself, and now the `PreToolUse` hook in my project settings doesn't fire for them. Why?**

Your mod ends the chain before that hook is reached. `PreToolUse` hooks from every settings file other than managed settings, and those from plugins' `hooks/hooks.json`, run after the last mod calls `next`, as part of Claude Code's own behavior. A mod that answers `tool.call` without calling `next` prevents them from running:

```javascript
on('tool.call', { tool: 'Bash' }, async () => {
  return { deny: 'Bash is turned off in this project.' }
})
```

A mod that calls `next` lets them run and sees their decision in the result that `next` returns. Managed settings are the exception: their `PreToolUse` hooks run before any mod's `tool.call` hook.